`gateway.replicaCount` on the second install can go up at the very end of a certificate option change on a Claude Enterprise MCP tunnel. This step is optional and applies to Helm. After you remove the first install and add back any hosts that you removed, you can raise the second install's value to the one that the first install had, and then apply the change.